**Getting a new Zoom access token without re-authorization**

To obtain a fresh Zoom access token without sending the user through authorization again, an app presents its stored refresh token together with its own credentials. The credentials travel as HTTP Basic authentication, with the client ID and client secret joined by a colon and base64-encoded. The body is form-encoded, so the content type is `application/x-www-form-urlencoded`. As documented in the token-lifecycle guide of the partner-built Zoom plugin (anthropics/knowledge-work-plugins), this is a POST to `https://zoom.us/oauth/token` with the `refresh_token` grant type.

```
POST https://zoom.us/oauth/token
Authorization: Basic base64(CLIENT_ID:CLIENT_SECRET)
Content-Type: application/x-www-form-urlencoded

grant_type=refresh_token&refresh_token=<token>
```